**Q: What does an interrupt do to running scripts?**

It ends them. In a Claude Managed Agents session with async tools (beta, header `managed-agents-2026-04-01`), a `user.interrupt` event ends every open script of the threads that it reaches, and it closes their open calls too.

The scope is the set of threads that the interrupt reaches, and within those threads all open scripts end. If a reached thread has a deploy script and a test script open, both end. To stop a single custom tool call while the other scripts continue, stop the work in your code and send a `user.custom_tool_result` with `is_error` set to `true`.